Logistics coordinator Sven has offices on two continents, and a recurring agent report keeps arriving at an odd hour. He wants the whole timing picture: the pattern, the clock it follows, the last run and the next ones.

The Anthropic Terraform provider's `anthropic_beta_deployments` data source exposes this for Claude Managed Agents deployments. A deployment's `items.schedule` is its recurring cron schedule, and null means manual-only. Its `cron` variant has four read-only attributes: `expression`, `timezone`, `last_run_at` and `upcoming_runs_at`. `timezone` is an IANA timezone identifier, such as "America/Los_Angeles" or "UTC".

```hcl
data "anthropic_beta_deployments" "active" {
  status = "active"
}

output "schedules" {
  value = [for d in data.anthropic_beta_deployments.active.items : d.schedule]
}
```

Sven reads `timezone` beside `expression` to see which office's clock the schedule follows.